A monorepo maintainer has a script that runs tests after Claude edits files. It should test the package Claude is currently in, but it always tests from the folder where the session began, even after Claude has changed folders or moved to a separate working copy.

Her script is a Claude Code hook, and hooks receive JSON about each event: on stdin for command hooks, as the POST body for HTTP hooks. The `cwd` field in that input JSON follows Claude around. After Claude enters a worktree, `cwd` is the worktree root; after Claude runs `cd`, it is the new directory.

The script should parse the input and read `cwd` whenever it needs Claude's current directory. The `${CLAUDE_PROJECT_DIR}` placeholder doesn't serve here, because it stays at the session's starting directory when Claude enters a worktree.